Priya runs observability for a logistics company. Her organization has registered an OpenTelemetry destination with Anthropic. A new team has just been given its own workspace and an old pilot workspace is being retired, so she needs to see which workspaces the destination covers and adjust them one at a time.

The Claude API's beta Organization endpoints keep a workspace list for each telemetry destination. Priya reads the list first, and the newest entry comes back at the top:

```
GET /v1/organizations/telemetry_destinations/{destination_id}/workspaces
```

Adding and removing share one path and differ only in the method. Each request handles one workspace, named by `workspace_id`:

```
POST   /v1/organizations/telemetry_destinations/{destination_id}/workspaces/{workspace_id}
DELETE /v1/organizations/telemetry_destinations/{destination_id}/workspaces/{workspace_id}
```

She sends `POST` with the new team's workspace to put it on the list, and `DELETE` with the pilot workspace to take it off.